Every flag on a payroll run is a person's pay, so asking the owner one blanket "looks good?" is not allowed. Instead Claude takes each flagged timesheet problem separately, explaining the finding and the consequence of leaving it alone, and asking for the owner's decision, which it notes down and carries out. This one-by-one review is how the payroll-prep skill in Anthropic's small-business plugin resolves flags.